**`GetAudioRawdataHelper()` in the Zoom Meeting SDK for Windows**

`GetAudioRawdataHelper()` returns an `IZoomSDKAudioRawDataHelper*`, the object through which a C++ application subscribes to raw meeting audio. The zoom-meeting-sdk-windows skill, part of the partner-built Zoom plugin for Claude in the anthropics/knowledge-work-plugins repository, shows it in use. The code includes `<rawdata/rawdata_audio_helper_interface.h>`, defines a delegate (a class whose callbacks receive the audio) deriving from `IZoomSDKAudioRawDataDelegate`, and passes a new instance to `subscribe()`.

```cpp
#include <rawdata/rawdata_audio_helper_interface.h>

// ZoomSDKAudioRawDataDelegate derives from IZoomSDKAudioRawDataDelegate
IZoomSDKAudioRawDataHelper* audioHelper = GetAudioRawdataHelper();
audioHelper->subscribe(new ZoomSDKAudioRawDataDelegate());
```